# Worked example: what the scan reads in one skill on Claude Desktop on 3P

A user on Claude Desktop 20.10192.0, in a third-party (3P) deployment with skill scanning on, uploads a skill. Skill scanning has a model check the skill for signs of malicious content. Besides its text instructions, the skill holds these files:

```
logo.png
package-lock.json
templates.tar.gz
report.docm
```

**`logo.png` and `package-lock.json`.** The scan skips these because of their names, as it does PNG and JPEG images, PDFs, and dependency lock files. In a skill it never looks inside them, so a script saved as `logo.png` would go unread. A plugin differs slightly: there the scan reads an image or a PDF only if the file holds plain text.

**`templates.tar.gz` and `report.docm`.** The scan can't open archives or Office files, so its model sees their names at most. Since Claude Desktop 20.3155.0 the app saves a skill with such files, and since 20.10192.0 it saves an uploaded plugin with them. Their contents remain unchecked. The same holds for databases and compiled programs, and Claude can run such a program in a session.

**Result.** The text passes, but the skill gets **Caution**, because archives and macro-capable Office files such as `.docm` lead to that result, as do programs and compiled libraries. The summary in the scan record, the log record sent for the scan, starts with "The scan couldn’t open every file."

Removing those two files could produce **Pass**. That would mean that the scan saw no sign of malice, which isn't a guarantee of safety, and a program can read a file differently from the model.